A price sheet of $8 per million input tokens and $40 per million output tokens, halved to $4 / $20 in batch, identifies Claude Fable 5.2 on the Claude API. Its prompt caching rates per million tokens are $16 for a 1-hour write, $10 for a 5-minute write and $0.20 for a read (0.025 times input). The model, `claude-fable-5-2`, succeeded Claude Fable 5.1 and undercuts that predecessor's $10 / $50 pricing.